**Ctrl-C or Ctrl-D to quit the TypeScript MCP tutorial client? I assumed they were interchangeable.**

They behave differently. The TypeScript client from the Model Context Protocol (MCP) "Build an MCP client" tutorial starts the server itself, so the exit route matters. Ctrl-D closes the input, which ends the chat loop, and the client then shuts the server down before it exits. Ctrl-C stops the client at once, through this readline handler:

```typescript
rl.on("SIGINT", () => process.exit(130));
```

The orderly shutdown goes through the client's `cleanup()` method, which closes the connection held in `this.mcp`:

```typescript
async cleanup() {
  await this.mcp.close();
}
```

Press Ctrl-D when you want the server shut down first, and Ctrl-C when you need an immediate stop.